**Review checklist for a draft initiation report**

A reviewer can test a draft against the "Equity Research Initiation Report Template", a file in the initiating-coverage skill of Anthropic's `anthropics/financial-services` repository. Each question below has one acceptable answer under that template.

**Is the deliverable a Word file?** It must be a `.docx` document created with the DOCX skill, complete with proper styles, headers/footers and formatting. Markdown output fails the check, because the template tells Claude not to generate it.

**Does any page hold only a section header or only one chart?** Either case is an orphaned section, which is forbidden. The standard is maximum density, meaning that each page is packed with information and mixes text, charts and tables.

**Are the analysts fully identified on Page 1?** The research analysts block should show, for each person, a name, credentials (Ph.D., CFA and M.D. are the examples), an email address and a phone number.

**Does the gray header bar read correctly?** It should give the rating first, such as OUTPERFORM or NEUTRAL, and then "RECOMMENDATION / COMPANY UPDATE".

**Do the Page 1 bullets follow the house style?** They should lead with numbers and quantification where possible and stay specific and concrete. Any "versus" should be changed to "vs."

**Are the years in the Page 1 metrics table labeled properly?** The table should span five years, made up of three historical years plus the current year and the next as projections. Actual or historical years take the suffix "A", and estimated or projected years take "E".